A data engineer at a logistics firm keeps pasting the same database schema into every conversation so that the AI assistant can write correct queries. When a column changes, she has to hunt down the new definition and paste it again.

The Model Context Protocol (MCP) has a feature built for this: resources. A resource is data that an MCP server shares with clients in a standardized way to give a language model context. Files, database schemas and application-specific information are typical examples, so her schema qualifies directly.

She can run an MCP server that exposes the schema as a resource. Under the MCP 2026-07-28 specification, every resource is uniquely identified by a URI, following RFC 3986. A source file, for instance, can be identified as `file:///project/src/main.rs`, and that URI is how a client refers to it.